"How to ship and scale agents with Claude Managed Agents," Anthropic's hands-on webinar workshop, asks participants to complete three preparation steps. First, they clone the workshop repository at cwc26.short.gy/workshops. Second, they enter the session's repo with this command:

```
cd cwc-workshops/ship-your-first-managed-agent
```

Third, they have their Anthropic API key ready.